**Admin role and MCP tunnels**

The admin role in your organization is what permits changes to MCP tunnels on Claude Platform (research preview). An admin can create and archive tunnels, rotate the tunnel token, and manage certificates in the Claude Console. The developer role is read-only here: it can open the **MCP tunnels** page and look at tunnel details, but it cannot modify them.